**Do `Grep` totals shrink with `head_limit` or `offset`? (TypeScript Agent SDK)**

Limiting a counting search with `head_limit` or `offset` can shorten the entries that the `Grep` tool lists. From Claude Code v2.1.208 on, the totals still cover every result. On versions older than v2.1.208, the same truncation cut the totals down too, so figures from those versions may reflect only part of the result set. In the TypeScript Agent SDK, the totals in question are `numFiles` and `numMatches` on a `GrepOutput` with `mode` `"count"`.